An IT administrator at a logistics company manages Claude on an Enterprise plan. He is tired of scanning a list of admin pages to find the one he needs, and he also wants to know where alerts for the organization show up.

The new Organization settings menu in Claude, announced on Dec 10, 2026 as rolling out on Team and Enterprise plans, covers both needs. It groups pages into collapsible sections, and it places search and a notifications bell at the top of the page. To find a page, he can expand a section or use search at the top.

One condition affects alerts. Enterprise organizations with Home keep using Home for notifications. If his company has Home, that is still where he checks notifications. The exception names only Enterprise organizations, so Team plans are outside it.